Before the admin signs anything, the platform engineer for a solar-quote generator asks what a signature could change. The product calls Claude Models on Google Cloud (Google managed). Its single Google Cloud project is linked and handles requests from every installer, whether eligible for no-retention handling or not.

The signature could affect the entire project. On Claude Models on Google Cloud (Google managed), accepting the terms for offering end customers zero data retention (ZDR) can give ZDR to a whole linked project. That conflicts with the rule that, on the models the terms cover, eligible end customers get ZDR and the rest get standard retention.

The engineer should read "Keep ZDR off a Google Cloud project" before the admin accepts. The company should also contact its Anthropic account team first, as on any cloud platform, since access might need to be set up, and wait for confirmation before treating ZDR as on.